Diego's chat application can render interactive HTML panels, yet the Model Context Protocol (MCP) servers it connects to keep sending plain text. Nothing in his opening handshake tells them the app can do more.

In the design of SEP-2133, the MCP extensions proposal created 2025-01-21, a client declares support for extensions (optional additions to the protocol) in `params.capabilities` of its `initialize` request. The `extensions` entry sits beside core capabilities such as `roots`:

```json
{
  "jsonrpc": "2.0",
  "id": 1,
  "method": "initialize",
  "params": {
    "protocolVersion": "2025-06-18",
    "capabilities": {
      "roots": { "listChanged": true },
      "extensions": {
        "io.modelcontextprotocol/ui": {
          "mimeTypes": ["text/html;profile=mcp-app"]
        }
      }
    },
    "clientInfo": { "name": "ExampleClient", "version": "1.0.0" }
  }
}
```

Here the UI extension's settings object lists `text/html;profile=mcp-app` under `mimeTypes`, which a server can check before offering UI features. This example uses protocol version `2025-06-18`. SEP-2133 is a historical record, so Diego should confirm details against the current MCP specification.